A user who manages custom domains for short links can do so from Claude with four tools. Adding a domain maps to `create_domain`, removing one to `delete_domain`, viewing the set to `list_domains`, and changing a domain's favicon to `update_domain_favicon`. These are the domain tools in the Claude connector from Linkly, the link-management and analytics platform.